**Working with Zoom webinar templates per user**

Webinar templates in the Zoom Meetings API are reached through a user rather than through a webinar, so the path takes a `userId`. Listing templates means a GET on `/users/{userId}/webinar_templates`, whose operation ID is `listWebinarTemplates`. Creating one means a POST to that same address, identified as `webinarTemplateCreate`. Both endpoints are listed under the Webinars tag in the Meetings reference of the partner-built Zoom plugin, part of Anthropic's knowledge-work-plugins GitHub repository.